**We have a migration that touches hundreds of files. Can Claude Code split that up and work on the pieces at the same time?**

That's the job of `/batch <instruction>`, a skill bundled with Claude Code for large-scale changes done in parallel.

```
/batch migrate src/ from JavaScript to TypeScript
```

It researches the codebase, breaks the work into 5 to 30 independent units, and shows you a plan. After you approve the plan, it spawns one background subagent per unit, each in an isolated worktree. Every subagent implements its unit, runs tests, and then opens a PR or reports what happened. `/batch` needs a git repository, or a `WorktreeCreate` hook (outside git, v2.1.281 or later).